For a seminar on seasonal illness, a public health student needs a real case in which a field team spotted an outbreak of chest infections early and worked out its cause. Anthropic's customer story on the International Rescue Committee (IRC) offers one from Burkina Faso. The IRC team there used an offline health dashboard, built with Claude Enterprise, to analyze trends across multiple months. That analysis caught a spike in respiratory infections in February 2026: more than 25,000 pneumonia cases in a single month. The team traced the spike to harmattan winds, unusually warm and dusty, that arrived ahead of the usual seasonal peaks. A view across months was new for the team, because such analysis had been impossible while data was reviewed one month at a time.